**Seeing and stopping standing work from inside a channel**

A channel member who wonders what Claude Tag has scheduled there doesn't need the Owner-only Activity page. The channel's scheduled jobs and watches are visible to everyone in it, and any of those people may ask Claude to disable one. To get the list, mention Claude in the channel and ask about its triggers, with a message such as:

```text
@Claude what triggers do you have set up in this channel?
```